**Roughly a tenth of our calls need Claude's most capable models with EFS. How do I carve those out and leave the rest alone?**

Give that tenth its own workspace. Enterprise Frontier Safeguards (EFS), currently in beta, takes in all requests to all models in a Claude Platform workspace once it takes effect, so separate workspaces are how you cover part of your traffic. Set up EFS on one workspace and keep the remaining calls in another. Routing then depends on what each caller sends: the Developer API key or the workspace ID determines which workspace handles the request. In practice, the code path for those calls sends the EFS workspace's key or ID, and everything else keeps sending what it sends today.